**Seeing which reports get rated**

Marisol runs Claude adoption at a design agency and shares usage analyses with studio heads. She wants to learn which ones draw a reaction, and she hopes to chart the scores people give.

The Compliance API covers the first goal only. The analyses are Smart Reports, aggregate views of the organization's usage over a date range, and `claude_insights_report_feedback_submitted` is logged when feedback is submitted on one. The feedback can come from an organization admin, from a member the report was shared with, or from the delegate who ran it (a member allowed to run reports on a limited scope).

```http
GET /v1/compliance/activities?activity_types[]=claude_insights_report_feedback_submitted
```

Each event records which report was rated. It leaves out the ratings and the member's written comment, so Marisol can count feedback per report from this feed but cannot chart the scores.